**Is there a way to spend more inference compute on the image itself with Claude Fable 5.1?**

*I've tuned plenty of text pipelines, but this workload is dense charts, and I want extra compute aimed at the visual input.*

Yes: give the model a crop tool. Test-time compute is the computation spent while the model works on a request, as opposed to during training. A tool that returns a chosen region of an image, cropped and enlarged, scales that compute with image tokens, the tokens that represent image content for the model. The enlarged crops let Claude Fable 5.1 examine specific details in more depth. A working tool definition is in the crop tool recipe at https://platform.claude.com/cookbook/multimodal-crop-tool.